`:thinking` and `:text` are the two block types that a Ruby program distinguishes when thinking is active on a Claude API request. A `:thinking` block carries the model's reasoning and is read with `block.thinking`. A `:text` block carries the answer and is read with `block.text`. This Anthropic Ruby SDK example uses Claude Opus 5.6:

```ruby
message = client.messages.create(
  model: :"claude-opus-5-6",
  max_tokens: 16000,
  thinking: { type: "adaptive" },
  messages: [{ role: "user", content: "Solve: 27 * 453" }]
)

message.content.each do |block|
  case block.type
  when :thinking then puts "Thinking: #{block.thinking}"
  when :text then puts "Response: #{block.text}"
  end
end
```